# Decision guide: setting caching hints on an MCP server

Server authors targeting Model Context Protocol (MCP) version 2026-07-28 can settle their caching hints with three questions.

**1. Does this result need hints at all?**
Hints are mandatory when the result has `resultType: "complete"` and comes from `tools/list`, `prompts/list`, `resources/list`, `resources/templates/list`, `resources/read` or `server/discover`. An interim `resultType: "input_required"` result from a multi round-trip request is not cacheable and carries none. The hints are two fields: `cacheScope`, which says who may cache the response, and `ttlMs`, an integer count of milliseconds during which the client MAY consider it fresh.

**2. Does every user get the same response?**

| Situation | `cacheScope` | Consequence |
| - | - | - |
| A list of tools, prompts or resource templates that is identical for all users | `"public"` | Any client, shared gateway or caching proxy MAY store it and serve it to any user. |
| A list filtered per user | `"private"` | Reuse is allowed only within the same authorization context. |
| A `resources/read` result that depends on the authenticated user | `"private"` | Caches MUST NOT be shared across authorization contexts. |

Marking a response `"public"` declares that it holds no user-specific data. Marking it `"private"` declares that it holds data not meant to be shared between callers, so a different access token requires a different cache.

**3. How long can clients reasonably skip re-fetching?**
The value of `ttlMs` MUST be `>= 0`. A positive number such as `300000` tells clients they SHOULD treat the result as fresh for that period after receipt, 5 minutes in this case. Choose `0` when the response should be considered stale immediately, which leaves clients free to re-fetch each time they need it.